A data engineer hands her weekend cover a note whose third line reads "Run the script." On Saturday he messages to ask which script, with which options, and on which machine. The first tip in the `/runbook` skill of Anthropic's Operations plugin speaks to exactly this: "Be painfully specific." By that tip's standard, "Run the script" is not a step. Its example of a real step is "Run `python sync.py --prod --dry-run` from the ops server". That version names the file, gives both flags and says where to run it, which answers each of her colleague's three questions. The skill's template for a runbook, a step-by-step procedure for a recurring task, asks for the same precision, since each step has a slot marked `[Exact command, action, or instruction]`. She can rewrite her third line with the full command and the machine it runs on.